Getting the Sentry triage report in front of a team takes extra wiring, because a scheduled run leaves the report in the Managed Agents session's files rather than sending it to an inbox. The approach given in the production notes of the Sentry quickstart in anthropics/claude-quickstarts (`managed-agents/sentry/skill.md`) starts with a webhook registered for the `session.status_idled` event. The operator's code then downloads the file, `TRIAGE_REPORT.md`, and posts it to Slack.